"Sandbox-per-session" is the label that Claude Managed Agents (beta) uses for one of its self-hosted deployment patterns. Each time a session runs under this pattern, it gets a fresh sandbox instead of one shared with other sessions. That sandbox can have its own filesystem, its own resource limits, and its own network controls. Three setups implement the pattern: Anthropic's Helm chart on Kubernetes, a spawn script called by the `ant` CLI, and an SDK poller written in your own code.